**Question:** I've used domain filters on search before. Does the page-fetching tool have something similar so I can control which sites it pulls from?

**Answer:** It does. The web fetch tool `web_fetch_20250910` in the Claude API beta Messages endpoint (`POST /v1/messages`) has two optional fields for this, and each takes an array of strings. `allowed_domains` is the list of domains to allow fetching from. `blocked_domains` is the list of domains to block fetching from.

This definition allows fetching from `example.com`:

```json
{"type": "web_fetch_20250910", "name": "web_fetch", "allowed_domains": ["example.com"]}
```

This one blocks fetching from `example.org`:

```json
{"type": "web_fetch_20250910", "name": "web_fetch", "blocked_domains": ["example.org"]}
```